The clinical-trial-protocol skill in anthropics/healthcare closes its sample size section with a justification. The protocol cites the similar trials behind its assumptions by NCT number and names the software used, with nQuery, PASS, R and SAS PROC POWER given as examples. It also carries this disclaimer: "Sample size calculations are preliminary and subject to biostatistician review and validation prior to study initiation. Final sample size may be adjusted based on updated assumptions or regulatory feedback."